An accepted `budget` update resumes a Claude Managed Agents session paused at `budget_reached` automatically, with no follow-up event needed to restart the paused work. The new amount has one reference point, the consumed list cost, and must be above it. The old cap plays no part in the comparison, so the new value may be higher or lower than the old one. Budget amounts are expressed in cents, which makes "500" equal to $5.